# Decision guide: restricting Claude Code Remote in self-hosted sessions

Anthropic's control plane gives Claude Code cloud sessions its own MCP server, Claude Code Remote. Claude relies on it to follow pull request activity, attach additional repositories, create cloud scheduled tasks, and start or steer other cloud sessions. An operator of a self-hosted environment (public beta on Team and Enterprise plans, with sessions executed by your own runner process) can restrict it in several ways. Each way must cover all three names the server can be registered under: `Claude_Code_Remote`, `claude-code-remote`, and `bf7c680d-5fdc-5ef4-b4a0-abadb619bf0a`.

**You object to one tool only.** Deny that tool and keep the others. Take each server rule, which is `mcp__` plus the name, and append two more underscores and the tool name. For `add_repo`:

```json
{
  "permissions": {
    "deny": [
      "mcp__Claude_Code_Remote__add_repo",
      "mcp__claude-code-remote__add_repo",
      "mcp__bf7c680d-5fdc-5ef4-b4a0-abadb619bf0a__add_repo"
    ]
  }
}
```

**You want none of its tools.** Use the same three rules without the `__add_repo` suffix. Names are matched exactly, including case, and a server-level rule also covers tools added later.

**You want no connection to the server.** Deny rules remove tools. To stop the server from connecting at all, list the three names, with no `mcp__` prefix, as `serverName` entries under `deniedMcpServers` instead.

**You already block it another way.** A `managed-mcp.json` file, the `disableSideloadFlags` setting, or an `allowedMcpServers` list that blocks `claude-code-remote` leaves a gap: new sessions still load the server's repository tools. Those can include `add_repo`, `check_repo_access`, `list_repos`, and `register_repo_root`. Adding the three server-level `permissions.deny` rules removes them, and this requires Claude Code v2.1.301 or later.